Matching on message text is unreliable when an organization's compliance settings refuse a delete in the Claude Compliance API. `DELETE /v1/compliance/apps/projects/{project_id}` on a project in the new projects experience words the refusal one way, and `DELETE /v1/compliance/apps/chats/files/{claude_file_id}` on a file of that project words it another. In both cases the status is 403, the type is `permission_error`, and missing scopes are not the cause. Read `error.details.error_code`, which holds `organization_requires_own_api_key` or `organization_compliance_restricted`.